Kenji, a freelance developer, is evaluating a vendor's remote MCP (Model Context Protocol) server. He has mistyped a header name twice while copying connection details from an email. The vendor publishes a Server Card, a JSON document that describes the server's URL, headers and protocol versions.

The `--server-card <url>` flag of the MCP Inspector CLI connects to the server that the card describes, so nothing has to be copied by hand. The URL can be the card's own URL. It can also be the MCP endpoint URL, in which case the reserved `<url>/server-card` location is tried:

```bash
mcp-inspector --cli --server-card https://example.com/mcp --method tools/list
```

If Kenji knew only the vendor's domain, the CLI couldn't connect him through that domain's AI Catalog. That discovery isn't offered in the CLI, because choosing a catalog entry needs the web client's picker.